Where should the failure of an MCP tool be reported? The recommended place is inside the result object that the tool returns, rather than in a protocol-level error; a result carrying `isError: true` is the example given. As for error codes, the server should use the standard JSON-RPC ones. Both recommendations belong to the error handling guidance in `mcp_best_practices.md`, the best practices reference of the mcp-builder skill in Anthropic's `anthropics/skills` repository.